Deletion is unavailable for a Claude Managed Agents environment while even one session refers to it. A PHP developer replacing `my-dev-env` with a newer environment may still have sessions at work on the old one, and those sessions block its removal. The old environment can instead be frozen as read-only without interrupting them. The Claude PHP SDK does this with the beta method `archive()` on `$client->beta->environments`, given the environment's `env_...` ID.

```php
$client->beta->environments->archive($environment->id);
```